The nested `costBasis` object in TRES Finance `assetBalance` results has fields that the tres-cost-basis skill defines as follows. `costBasis` / `totalCost` is the total cost of current inventory. `totalRealizedGains` is net realized gains or losses, split by holding period into `totalShortTermRealizedGains` and `totalLongTermRealizedGains`. `cogs` is the cost of goods sold for disposals, and `proceeds` is the total proceeds from disposals. `totalRunningInventoryQuantity` is the current inventory quantity, and `runningBalance` is the running token balance.

```graphql
costBasis {
  costBasis
  totalRealizedGains
  totalShortTermRealizedGains
  totalLongTermRealizedGains
  totalCost
  totalRunningInventoryQuantity
  cogs
  proceeds
  runningBalance
}
```